# Questions and answers: asking Claude about your organization with Ontora

**What can a user ask once the Ontora connector is added to Claude?**
Questions about their own organization. Ontora's listing in the Claude marketplace says that the answers rest on the team's knowledge and on source evidence. The user can also find relevant people, teams and processes and explore the relationships among them.

**Can the evidence behind an answer be checked?**
Yes. Supporting quotes, transcripts and reports are available for review. The connector's tools for results, reports and transcripts include `query_campaign`, `aggregate_facts`, `get_question_results`, `get_report_outline`, `get_report_section` and `get_transcript_page`, along with two export tools, `export_report_markdown` and `export_transcript_markdown`.

**What does connecting require?**
The user signs in with an Ontora account and selects which workspaces to connect.

**Which connection is the right one, EU or US?**
The choice depends on the workspace's hosting region. A workspace hosted in the EU calls for the EU connection, and one hosted in the US calls for the US connection.

**What determines a user's access?**
In the listing's words, "Access follows your workspace membership and permissions." These are the membership and permissions that the user holds in Ontora.

**Which tools cover the organization and the account?**
The connector lists `get_organization_entity` and `resolve_organization_names` for organization information. For account information it lists `get_profile`, `get_my_permissions` and `list_connected_workspaces`.